**Q: Is there any fine print next to HIPAA for Claude's `/v1/messages` endpoint, or is it just one word?**

It is one word. The HIPAA status for the Claude Messages API, which applies to the `/v1/messages` endpoint, is "Eligible", and its details field holds only a dash, so no further details are listed. Compare the neighboring zero data retention entry, which says more: its status notes that restrictions apply to Covered Models, and its details read "Standard API calls for generating Claude responses." Neither of those phrases appears in the HIPAA entry. For broader context on both programs, Anthropic has a data handling overview.